**Q: I don't write code, I just use AI apps. Isn't MCP purely a developer concern?**

It benefits you too. For end-users, MCP (Model Context Protocol) results in more capable AI applications or agents. Specifically, those applications can access your data and take actions on your behalf when necessary. MCP is the open-source standard that connects AI applications to external systems, and while developers are the ones who build with it, the result shows up in the apps you use. An agent that can reach your Google Calendar and Notion to act as a more personalized assistant is one example of what that looks like from your side.